**Memory tool on Google Cloud: which variant?**

*We reach Claude through Google Cloud, and I see both an Anthropic managed and a Google managed offering. Does the memory tool work on each? A sister team on AWS wants to know about theirs as well.*

Each Google Cloud variant has it. The memory tool, which lets Claude keep files across conversations in storage that your application runs, is stable on Claude Models on Google Cloud (Anthropic managed) and on Claude Models on Google Cloud (Google managed).

Your sister team is covered on three AWS options, all stable: Amazon Bedrock, Amazon Bedrock (bedrock-runtime), and Claude Platform on AWS. Microsoft Foundry and the Claude API itself complete the list with the same status. On the model side, the tool requires a Claude 4 or later model.